A new release of self-hosted Claude Managed Agents does two things in order when started: it migrates the database schema, then it starts the server. The first stage can be held up by other work in the database, specifically a query or a transaction that has been running for a long time. On Kubernetes, rule this out before upgrading the server chart with Helm by looking at `pg_stat_activity` in your database and confirming that neither appears there.